"We applied a commitment we'd already made, so the purchase came out of budget we'd already approved," said Francois Lopitaux, SVP Product Management at ThoughtSpot. The purchase was Snowflake's inference API, and the commitment was the company's existing one with Anthropic. With money already set aside, ThoughtSpot's product team could begin building on the API. The transaction, described by Anthropic on September 23, 2026, went through Claude Marketplace.